`ZoomVideoSDKInitParams` carries the settings that turn on logging in the Zoom Video SDK for Windows. Setting its `enableLog` field to `true` enables the logs, and `logFilePrefix` supplies a prefix for the log files. The Zoom plugin's troubleshooting guide in anthropics/knowledge-work-plugins shows this setup as a debugging aid and gives the log location as `%APPDATA%\ZoomVideoSDK\logs\`.

```cpp
ZoomVideoSDKInitParams params;
params.enableLog = true;
params.logFilePrefix = L"zoom_video_sdk";
```